# Worked example: finishing the retirement of a draining S3 bucket

An administrator on Claude Platform uses Enterprise Frontier Safeguards (EFS, beta) with a customer-owned Amazon S3 bucket that was set up with CloudFormation and fixed role names. The organization is permitted to delete the bucket's External Storage, which is Anthropic's record of the bucket. The bucket has been detached from all workspaces, its status is `draining`, and its `slab/` and `media/` folders are empty.

She sends the Admin API delete with the Python SDK:

```python
client = anthropic.Anthropic()

deleted = client.beta.organization.external_storage.delete(
    "estrg_01SDCCSbTxrXDpWc1phhtcfK"
)
```

The response is a 400 error with `external_storage_in_use`, which is what a first call on a draining bucket returns. She gets the External Storage and finds `status.removal_started` set to `true`, so the removal is now irreversible. Had the value been `false`, the error's message would have told her what to do.

She resends the delete every few minutes. One attempt returns a 503, which means nothing changed, so she tries again later. A subsequent call succeeds. The process can take about 30 minutes, and a refusal that lasted beyond an hour would have called for the Anthropic account team.

With the delete finished, she removes Anthropic's access by deleting the CloudFormation stack. For fixed role names it is called `anthropic-storage-<organization ID>`; other setups use `anthropic-storage-<RoleDigest>`. Her bucket and its key are kept.

She notes two cautions for colleagues. Redeploying the template won't bring back Anthropic's access, so the account team must be contacted before the bucket is selected again. Nobody should select the bucket for a workspace while its roles are missing, either. With fixed role names, or on Claude Platform on AWS, Anthropic skips the check of a Draining bucket before a save, so a save can succeed while Anthropic is unable to write.